A travel consultant is going on leave, and the colleague covering for her needs to see everything discussed with a client about a safari. The messages sit in the consultant's Gmail, while the booking shows none of them.

The log-client-emails skill of the itinovo CRM plugin, listed in the Claude marketplace, closes that gap. The plugin works on itinovo, a CRM for travel agencies, tour operators and DMCs. According to the listing, the skill records in an itinovo booking the emails exchanged with its client in Outlook, Gmail or another mailbox, so that the booking's Communications tab holds the whole history.

One condition matters: the emails are found with that mailbox's own connector. In her case that is Gmail's connector. Once the messages are recorded, the colleague can read them in the Communications tab of the booking.